**Why let a script judge Claude's plan?**

A script gives an objective, machine-made verdict on a proposed set of changes, and its error messages identify the particular thing that is wrong. Because the check happens while the changes exist only as a plan, problems turn up before they reach real data. Claude can then rework the plan repeatedly while the original files stay unmodified. Agent Skills, the instruction and script packages that Claude uses, get these advantages from the pattern named plan-validate-execute.